A plugin change made partway through a Claude Code session doesn't require quitting and relaunching. Installing a plugin, updating it, turning it on or off, or editing its files on disk after the session started leaves that change pending. To bring pending changes into the live session, type the reload command, which also accepts an optional `--force` flag:

```text
/reload-plugins
```